Diego's company sends its Claude Code traffic through a gateway. When auto mode stalls, he cannot tell what went wrong or whom to ask.

Claude Code 2.1.337 improved auto mode for this case on gateways, cloud providers and self-hosted runners. Auto mode relies on a safety check of actions. When that check is refused or may be blocked, Claude or the session's error now says so, and also says who can fix it. Diego reads the message and takes the problem to that person.

A second improvement in 2.1.337 helps when he answers briefly. Auto mode reads a short reply such as "yes" together with Claude's question in more sessions than before, including Remote Control sessions and Team and Enterprise cloud sessions.